**`all`, `any`, `not` and leaf assertions**

`all`, `any` and `not` are the combinators of the JSON rule language in the Claude Cookbook guide "Content policy enforcement with Claude". They compose over leaf assertions, each an object with `field`, `op` and `value`. The available operators are eq, neq, gt, gte, lt, lte, in, not_in, contains, not_contains, regex and exists. This condition from the guide's synthetic data holds when both leaves hold:

```json
{
  "all": [
    {"field": "state", "op": "eq", "value": "NJ"},
    {"field": "ad_category", "op": "eq", "value": "gambling"}
  ]
}
```